Users who want to understand how the technology from Anthropic, the maker of Claude, works have a recommended place to read about it. The same destination serves people interested in Anthropic's research on making models safer, steerable, and more reliable, a topic relevant to Claude's occasional incorrect or misleading responses. That destination is the Anthropic research page at https://www.anthropic.com/research.